**Hi all! I'm having Claude fill in a spreadsheet through the computer use tool, and getting it to select one particular cell is fiddly. Is there a better approach?**

Use the fine-grained mouse control actions. The computer use tool offers `left_mouse_down` and `left_mouse_up`, which give finer control over the mouse, and these are the recommended actions for selecting individual cells. Modifier-key combinations are the other part of the approach, so use them along with those two actions.

Spreadsheet interaction remains one of the tool's known limitations. Even with `left_mouse_down`, `left_mouse_up`, and modifier keys in play, a complex spreadsheet operation might take multiple attempts, so allow for retries and check the result.